**Checking a tool call beforehand and processing its result afterward**

Blocking a dangerous operation or validating inputs has to happen while a tool has not yet run. In the Claude Agent SDK, a hook, which is developer code that the SDK invokes on a lifecycle event, gets that opportunity through the `PreToolUse` event. Reshaping a tool's result or setting off a side effect belongs after the tool has returned, which is when the `PostToolUse` event fires.